Read AI, an AI meeting notetaker listed in the Claude marketplace, can be connected to Claude so that users search, retrieve and work with their meetings there. Its listing names Zoom, Microsoft Teams and Google Meet, along with video conference platforms generally, as places the meetings can come from. It also states that no copy-paste is required.